Someone on Mei's team lengthened the nightly MCP server load test from 30 to 60 seconds. The next morning the job had exited `1` with `load_baseline_mismatch`, and Mei, on call for the pipeline, assumed the server had regressed.

It had not been judged at all. When the MCP Inspector compares a load run with a saved summary through `--load-baseline`, both runs must have the same shape: the same tool or scenario steps, concurrency, duration, request count, rate, open loop setting, connections, churn and stages. If anything differs, the Inspector exits `1` and lists every difference rather than comparing numbers that mean different things.

Mei can restore `--load-duration 30`, or save a new baseline by running the 60-second settings with `--format json > baseline.json`. For a stepped run, which runs consecutive stages at rising load levels, the comparison is made stage by stage.